The `notifications` filter is an object inside the `params` of a `subscriptions/listen` request in the Model Context Protocol (MCP) specification version 2026-07-28. By sending that request, a client opens a subscription, which is a long-lived notification stream from the server, and the filter names the event types the client wants on it. The server MUST NOT send notification types that the client has not explicitly requested. This filter, for example, asks only for tool-list changes:

```json
"notifications": {
  "toolsListChanged": true
}
```